**I keep flipping over to Sentry to read errors and then back to my terminal to fix them. Can Claude Code see those errors directly?**

Yes, through the Sentry MCP server. An MCP server exposes a service's tools and resources to Claude Code, and integrating Claude Code with Sentry's server gives you access to errors and issues from Sentry. You can then debug using the context of those issues without leaving your terminal. Anthropic gave this workflow as an example when it announced remote MCP server support in Claude Code on June 18, 2025.